The interval placeholders `[X]` and `[X interval]` are the parts you fill in when using the self-verification instruction for long-running Claude Fable 5 tasks. They set how often the model checks its work as it builds. The rest of the text has the model establish a checking method and use subagents to verify results against the specification.

```text
Establish a method for checking your own work at an interval of [X] as you build. Run this every [X interval], verifying your work with subagents against the specification.
```